Contributors who want to add a sample script to the Anthropic SDK for PHP, or change an existing one, have a place where the generator does not interfere. Most of the SDK is generated code, and manual patches to it may conflict with generator changes. One directory of the anthropics/anthropic-sdk-php repository is never modified by the generator, so all of its files can be freely edited or added to: `examples/`.